Saving progress between runs, a serverless job at a craft-supplies retailer decodes the "next" token from each channel listing, pulls out what looks like an offset, and rebuilds the token later.

Cursors in the Claude Tag API (beta, for Claude Enterprise organizations only) must not be parsed, modified, or constructed. The supported loop has four steps:

1. Send the list request.
2. Read `next_page` from the JSON response.
3. Send it unchanged as `page` (`Page` in C# and Go), keeping every other query parameter the same.
4. Repeat until a response has `"next_page": null`.

The job should pass along the exact cursor string together with the original parameters. One parameter is enforced explicitly: `include_inherited`, which selects stored or inherited values, returns `400` if it changes between pages. A listing with the other value begins again without a cursor.